**Decision guide: does the Make plugin for Claude list a tool for the task?**

Make is a plugin in the Claude marketplace for building Make automations and AI Agents from Claude. These questions compare common needs with what its listing states.

**Which Claude product do you work in?** If it is Claude Chat, Cowork or Claude Code, it is covered. The listing says that automations and AI Agents can be built, run and managed from these three without switching tools, with connections to the apps and data they need.

**Do you need to manage a data store as a whole?** Data stores are a kind of Make object that holds records, and five tools address them:

```
data-stores_list
data-stores_get
data-stores_create
data-stores_update
data-stores_delete
```

**Do you need to work on the records inside a data store?** A second set of five tools applies, and it lists update and replace as separate actions:

```
data-store-records_list
data-store-records_create
data-store-records_update
data-store-records_replace
data-store-records_delete
```

**Do you need to look up a connection or a team?** Both can be listed and fetched, through `connections_list` and `connections_get` or through `teams_list` and `teams_get`.

**Do you need to create, change or remove a connection or a team?** No such tool is listed, since list and get are the only actions offered for these two kinds of object.

**Do you want to review the work outside Claude?** By the listing's account, everything remains visible in Make's visual landscape, where it can be inspected and changed at any time.